The one-person IT department of a marketing agency has been given a secret key for the gateway that the agency's model requests go through. He searches the Admin Console for a place to paste it so that Claude's desktop app can connect, and finds none.

Claude Desktop on 3P, the third-party deployment, keeps this value in the managed-configuration key `inferenceGatewayApiKey`, shown in the app as Gateway API key. It is a string, available since version 1.2581.0, and it holds the API key for the configured inference gateway, whose address is set in `inferenceGatewayBaseUrl`.

His search failed because `inferenceGatewayApiKey` is not available in the Admin Console. He can set it in an MDM profile or the local configuration file, or have a bootstrap server return it.